**The "Can't reach" banner in Claude Desktop on 3P**

The "Can't reach" banner means that Claude Desktop on 3P (third-party inference) could not get a response from the host that the banner names. Behind a proxy, the usual causes are that the proxy resolved for that host is unreachable, requires a sign-in the app cannot perform, or does not allow the host. Use **Copy report for IT** on the banner to capture the details. Then confirm that the OS proxy settings, or the proxy key pinned from managed configuration, point at a reachable HTTP proxy, and that the proxy allows the inference host.